**`URL is unset or invalid` on a plugin's MCP server in Claude Code. Should I dig into the plugin's files and edit the URL?**

This error calls for setting an option. When `Invalid MCP server config for "<server>"` is followed by `URL is unset or invalid`, the server's URL uses a `${user_config.*}` option, a value you supply for the plugin, and that option isn't set. Set it from the Claude Code prompt, replacing `<plugin>` with the plugin's name:

```text
/plugin configure <plugin>
```

Read the wording carefully, because `has an invalid MCP url` is a separate error, and that one does mean the plugin's own configuration is at fault.